Prompt caching on the Claude API does not require a PHP developer to choose the block that carries the cache marker. The marker can be auto-placed on whichever cacheable block comes last in the request. In the Anthropic PHP SDK, this behavior is requested by passing `cacheControl:` as a top-level argument to `$client->messages->create(...)`, at the same level as `model:` and `messages:`.